The environment cache in Claude Code cloud sessions, a filesystem snapshot that lets new sessions skip the setup script, isn't permanent. The setup script runs again to rebuild it in several situations. Examples include editing the environment's setup script, changing the environment's allowed network hosts, and the cache reaching its expiry, which comes after roughly two days.